The `delta` object in a `content_block_delta` event, part of a Claude Messages API stream, updates the content block at the event's `index`. Its `type` tells you which field holds the update. The types include:

- `text_delta`, with the field `text`
- `input_json_delta`, with the field `partial_json`
- `thinking_delta`, with the field `thinking`
- `signature_delta`, with the field `signature`

A reader uses `index` to find the block and `type` to find the payload.